Creating agreements, managing legal requests, and searching contract data can all be done directly from Claude through a plugin built to automate legal intake and contract intelligence. That plugin is LinkSquares, and its entry on the Claude marketplace is found at claude.com/marketplace/plugins/linksquares. Those three activities are the ones that the marketplace entry puts forward in its opening description of LinkSquares.